**In-memory storage of Claude prompt cache entries**

Prompt cache entries on the Claude API involve KV (key-value) cache representations and cryptographic hashes of the cached content. Both are held in memory only and are not stored at rest. A standard entry has a minimum lifetime of 5 minutes, and an extended entry has a minimum lifetime of 1 hour. When that period has passed, the entry is deleted promptly, though not immediately.